Claude Tag, which lets Claude work in Slack, starts delivering work before an admin adds any connector. A connector is a credential that lets Claude act in an outside tool. With nothing but Slack content, Claude can catch a team up on a channel or thread, triage a request channel, turn a discussion into a doc, and track a project from channel history.